A desktop support technician at a museum can't get Claude's app configured properly on several Windows machines. She has been collecting screenshots and is unsure who should see them. The museum runs Claude Desktop on 3P, meaning the app uses a third-party provider for inference in place of Claude Enterprise.

Problems installing or configuring Claude Desktop go to the organization's Anthropic account team, and a diagnostic report should come first. She creates one on an affected device with **Help > Troubleshooting > Generate Diagnostic Report** and sends the file. Conversations aren't included in the report. Log lines can still quote text from a file, a message, or a tool's output, so she should review the files before sending them.